**Planning a Fable upgrade: 5.1 or 5.2?**

*We're on Claude Fable 5 and estimating prompt rework for either target. What areas would we be looking at?*

For Claude Fable 5.1 (or Claude Mythos 5.1), the guide lists these differences from Claude Fable 5: effort levels, finishing long tasks, user-facing progress updates, passing thinking blocks back unchanged, tool-call batching in agent loops, search triggering at low effort, formatting and writing density.

Claude Fable 5.2 (and Claude Mythos 5.2) is compared with earlier models in general. Its topics include approvals, code ownership, subagent delegation, caution that builds up, final reports, and prompts and harnesses designed for earlier models. It also covers effort calibration, finishing long tasks, user-facing progress updates and safeguard refusals.